A scheduled job might crash after submitting a finding to Anthropic but before recording that it did so. On restart it submits the finding again, and no damage results: the reply is a 200 and the case stays in the state that the first submission produced. That guarantee covers only the same response, so the job should store what it intends to send and reuse it. The behavior belongs to the respond call of the Safety Cases API, the beta Compliance API interface for answering Safety Cases.